An administrator pointing Claude Desktop on 3P (third-party) at Vertex AI uses managed-configuration keys that begin with `inferenceVertex`. The path to a GCP credentials file is given in `inferenceVertexCredentialsFile`. A Vertex AI base URL is given in `inferenceVertexBaseUrl`. The GCP region maps to `inferenceVertexRegion`, and the GCP project ID maps to `inferenceVertexProjectId`. Each is a Connection setting that carries the badge for Admin Console deployments.